Is the feature marked eligible, does Microsoft Foundry offer it, and is it excluded? A developer who answers those questions knows whether a Claude feature on Foundry falls under legacy zero data retention (Legacy ZDR), provided Anthropic has enabled that arrangement for the Azure subscription. The answers come, in order, from Anthropic's feature eligibility table, from "Feature support on Claude in Microsoft Foundry", and from the documented Legacy ZDR exclusions.